Writing his company's first Claude Code plugin policy, Olu is unsure what to call things. He is tempted to label the team's plugin catalog with a friendly nickname and to list plugins by bare name.

Claude Code's managed settings, the policy every machine in the organization reads, expect specific identifiers. Under `extraKnownMarketplaces`, a marketplace (the plugin catalog) is keyed by its own `name` from its `marketplace.json`. The entry holds a `source` object, and inside it a field also called `source` names the type, such as `github`. Under `enabledPlugins`, each plugin is written as `plugin-name@marketplace-name`.

```json
{
  "extraKnownMarketplaces": {
    "your-marketplace": {
      "source": { "source": "github", "repo": "your-org/your-marketplace" },
      "autoUpdate": true
    }
  },
  "enabledPlugins": {
    "code-formatter@your-marketplace": true
  }
}
```

Olu should open `marketplace.json`, copy its `name`, and use that string both as the key and after the `@`.